**Worked Example: A Session with the Ruby LSP Plugin in Claude Code**

A developer joins a Ruby project that contains a class named `UserController` and a module named `Invoice`. The Ruby LSP plugin from the Claude marketplace is enabled, so Claude Code has Ruby code intelligence automatically, and the developer can make requests in plain language. All four requests below are samples from the plugin's listing.

**Step 1: Understand a class.** The developer begins with "what does this class do" to get an explanation of unfamiliar code.

**Step 2: Locate a method.** The next request is "go to the definition of this method." Go-to-definition is one of the plugin's listed features, alongside hover documentation, code completion, signature help (a display of a method's parameters) and diagnostics (reports of problems in the code).

**Step 3: Trace usage.** Before changing anything, the developer asks "find all references to UserController." This matches the find references capability. A related navigation tool is workspace-wide symbol search, which looks across the workspace for a named item such as a class or method.

**Step 4: Rename.** The last request is "rename the Invoice module across the project," which corresponds to the rename symbol capability.

Renaming is one of several edits that the plugin offers. It also has extract-to-variable and extract-to-method refactorings, which move a piece of code into a new variable or a new method, and code actions that provide quick fixes.